**Who pays when I use @Claude in Slack, me or the company?**

It depends on whether you use a channel or a private chat. Under Claude Tag, the beta Slack integration for Team and Enterprise plans, tagging @Claude in a channel is charged to your organization. Sending Claude a direct message is charged to your own Claude account instead. For example, if you tag Claude in your team's channel to handle a task, the organization covers it; if you open a DM with Claude and ask the same thing there, the usage lands on your account.